Beautiful.ai, the plugin in the Claude marketplace that builds and edits presentations in the chat, reviews the slides it works on. Its listing on claude.com states that it "checks how each slide renders and fixes what looks wrong." The check is applied slide by slide, and the plugin makes the corrections itself.